Eligible for HIPAA readiness, and eligible for zero data retention with restrictions on Covered Models: these are the data-handling statuses of Claude's reasoning between tool calls at `/v1/messages`. That reasoning goes by the name interleaved thinking. Not every model offers it. On the Claude API, for instance, Claude Opus 5.6 has it as available, while Claude Haiku 4.5 has it in beta and only with the deprecated extended thinking.